No change from the sandbox reaches the hosted store, yet files on local disk can still be rewritten by `bash` commands, by custom tools, or by MCP servers running from the sandbox. Protection comes from three places: `write` and `edit` decline to write in the store's directory, the worker skips uploading from it, and store endpoints refuse writes using the session's `secret` (C# and Go: `Secret`). In self-hosted Claude Managed Agents (beta), this is how a memory store attached with `read_only` access behaves.